**What does `ca_file` do in an MCP tunnel config, and is setting the path all there is to it?**

`upstream.tls.ca_file` tells `mcp-proxy`, the proxy in the Claude Enterprise MCP tunnel stack, where to find a CA bundle for verifying `https://` routes. It has no default.

The path isn't enough on its own, since the bundle also has to be mounted in the proxy's container. On Helm, mount it with `gateway.extraVolumes` and `gateway.extraVolumeMounts`. On Docker Compose, add a read-only bind mount on the `mcp-proxy` service. Then reference the mounted file (this path is only an example):

```yaml
upstream:
  tls:
    ca_file: /certs/ca-bundle.pem
```

An `https://` route needs either `ca_file` or `include_system_cas: true`.